**Which events survive an MCP server restart when subscriptions live in memory**

Events that occur between a server restart and the client's next refresh are recoverable only for some event types in the Model Context Protocol Events extension (SEP-3415, Final, created 2026-10-05). With a durable upstream behind the type, the cursor saved by the client brings them back, but for emit-only types they are lost. The gap arises when the server held each webhook subscription's name, arguments, callback URL, secret and `id` only in memory, an option open to servers that grant short TTLs.